A multiplayer trivia game moved its Claude calls from blocking code to `asyncio`. One function reads response headers and then extracts the message, and since the move it no longer ends up holding a message.

In the Anthropic Python SDK, `.with_raw_response` gives access to the raw HTTP response, and what it returns depends on the client. The synchronous `Anthropic` client returns an `APIResponse`, whose `.http_response` attribute holds the underlying `httpx2.Response`. The `AsyncAnthropic` client returns an `AsyncAPIResponse`, and four of its methods have to be awaited: `.parse()`, `.read()`, `.text()`, and `.json()`.

```python
from anthropic import AsyncAnthropic

client = AsyncAnthropic()


async def main() -> None:
    response = await client.messages.with_raw_response.create(
        max_tokens=1024,
        messages=[{"role": "user", "content": "Write a trivia question"}],
        model="claude-opus-5-6",
    )
    message = await response.parse()
    print(message.content)
```

The game's fix is the `await` in front of `response.parse()`.